**Letting a client library or the CLI handle Claude Tag headers**

Automatic `anthropic-version` and `anthropic-beta` headers come with both the SDKs and the `ant` CLI when they call the Claude Tag API, a beta for Claude Enterprise organizations only. From a terminal, the endpoints sit under `ant beta:organization:claude-tag`. In code, the path runs from beta to organization to Claude Tag. Java writes it `client.beta().organization().claudeTag()`, Rust `client.beta().organization().claude_tag()`, PHP `$client->beta->organization->claudeTag`, TypeScript `client.beta.organization.claudeTag`, and C# and Go `client.Beta.Organization.ClaudeTag`. The base spelling that these vary from is `client.beta.organization.claude_tag`.